Late in a hackathon, a student named Aisha asks her team's server for a single document and is puzzled to find a list in the reply. She expected the text itself and cannot tell where it is.

Aisha is reading a resource over the Model Context Protocol (MCP), where a resource is data that a server exposes for inclusion in prompts to Claude. The MCP server's response to a resource read contains a `contents` list. A client typically needs only the first element, which holds the actual resource data along with metadata such as the MIME type. In her Python MCP client:

```python
result = await self.session().read_resource(AnyUrl(uri))
resource = result.contents[0]
```

For a text resource, the data is in `resource.text`, and `resource.mimeType` tells her how to handle it.